One approval on the connected app's screen is what express admin setup takes, on the connectors that have it; only some do. The general requirement is that an admin in Claude and an admin in the connected app are both involved. These are Anthropic's setup terms for Claude auto-connect, which links members to supported apps the first time they use them.